A Claude Enterprise organization can retrieve a plugin marketplace without sending any beta header, provided that the request includes `anthropic-version`. That version header is mandatory on any request that omits the beta one. The optional beta header for this call, Get Plugin Marketplace in the Claude API's Plugins API, is `anthropic-beta: ce-plugins-2026-09-01`, which the endpoint accepts without demanding it. Organizations with HIPAA readiness enabled and Claude Platform (Claude Console) organizations cannot use the Plugins API.